**Three review prefixes can be purged, one cannot**

Versions under `review-cases/*`, `review-summaries/*` and `review-notices/*` can be listed (`s3:ListBucketVersions`) and permanently deleted (`s3:DeleteObjectVersion`) by the review role of an Enterprise Frontier Safeguards (EFS) Amazon S3 bucket. Versions under `review-responses/*` cannot. While the role acts for removal, it loses its statements for reading objects, writing objects and calling `s3:ListBucket`, since each of them rejects the removal identity. That `aws:SourceIdentity` value is `anthropic-efs-review-removal`. Anthropic's Terraform copy showing the policy is meant for review, and the only file a customer runs is the one from the **Connect storage** dialog box.